**On the follow-up request after running a bash tool command, is sending only the output enough? I assumed the Claude API remembers the earlier turn.**

It doesn't; the API is stateless. Call `client.messages.create` again with the same bash tool definition and the conversation so far: the original user message, the assistant message holding the `tool_use` block, and a `user` message whose `tool_result` has the matching `tool_use_id`. In Python:

```python
response = client.messages.create(
    model="claude-opus-5-6",
    max_tokens=1024,
    tools=[{"type": "bash_20250124", "name": "bash"}],
    messages=[
        {"role": "user", "content": "Which directory am I in?"},
        {"role": "assistant", "content": [
            {"type": "tool_use", "id": "toolu_01A09q90qw90lq917835lq9",
             "name": "bash", "input": {"command": "pwd"}}]},
        {"role": "user", "content": [
            {"type": "tool_result", "tool_use_id": "toolu_01A09q90qw90lq917835lq9",
             "content": "/tmp\n"}]},
    ],
)
```

Claude then asks for another command in the same session or completes its answer. Repeat the run-and-return cycle for as long as `stop_reason` is `tool_use`.